During a cleanup, an engineer at a telecom support company finds the signing key of their self-hosted Claude Managed Agents server in a shared folder. Their agents reach a ticketing MCP server and a billing MCP server, each behind its own authorization server. Her first idea is to give the server a new key and close the incident.

The key signs workload authorization grants, the beta feature in which the server issues a short-lived JWT identifying an agent and trades it for an OAuth access token. Whoever holds the signing key can sign as any agent, so the exposure covers every agent and not just one.

A leaked key keeps working until every authorization server drops it. She needs the owners of both the ticketing and the billing authorization servers to drop the old key. If only one does, the key still works at the other.